The Claude Mythos Preview System Card provides detailed documentation of Claude Mythos Preview and is published at https://www.anthropic.com/claude-mythos-preview-system-card. It is a standalone document. That sets it apart from the system cards for Claude Mythos 5, Claude Mythos 5.1 and Claude Mythos 5.2, each of which is shared with the Claude Fable model of the same version.